Otter breaks down information silos by being accessible across departments, according to Anthropic's case study on the AI Meeting Assistant. The study contrasts it with specialized tools that cost constraints limit to specific teams and says Otter's competitive pricing enables company-wide deployment. Otter's Richard Tasker said, "The value is in having everybody using the same AI meeting note taker regardless of which virtual meeting platform is used," and tied this to smoother information exchange and handoffs between teams.